**Q: I'm new to Anthropic's claude-for-legal repository on GitHub. Is there something in it that will draft part of a court brief, and how do I start it?**

Yes. The litigation-legal plugin, also called the Litigation Counsel plugin, includes a skill named brief-section-drafter. It drafts one section of a brief in house style and keeps it consistent with the case theory. Its stated standard is "every fact cited, every case checked, every argument tied to the theory."

You invoke it as a slash command with the section as the argument:

```
/brief-section-drafter statement of facts
/brief-section-drafter argument II
```

It is also meant to be used for plain requests such as "draft the [section]", "write the statement of facts" or "argument section on [issue]".